A small security consultancy maintains a threat-report drafting tool on Claude Mythos 5. A new hire has a pull request ready that changes the model ID to `claude-mythos-5-2` and asks whether it can merge today.

One check comes first: confirm that the organization has access to Claude Mythos 5.2. The model is the counterpart to Claude Fable 5.2, with the same capabilities, and it is available only to organizations verified through Anthropic's verification programs. The Cyber Verification Program is one such program.

Once access is confirmed, the ID change on the Messages API looks like this in Python:

```python
model = "claude-mythos-5"  # Before
model = "claude-mythos-5-2"  # After
```

Requests to `claude-mythos-5-2` follow the same baseline rules as requests to `claude-fable-5-2`.